The head of IT at a growing company is happy for the customer success team to look things up through an AI assistant, but she is not ready for them to change anything that way. She would also like a means of turning the whole thing off.

The WorkOS connector, which lets people manage a WorkOS workspace from Claude, gives admins both options: they can restrict the connector to read-only, or they can disable it. Restricting it to read-only fits her plan, since the team can still ask Claude to look up organizations, users and memberships. A further limit always applies, whatever she chooses: access is scoped to what each user's role is allowed to do, so a team member cannot do more through Claude than that role permits.